**My MCP tool schema nests things a few levels deep and uses `$ref` and `oneOf` in places. Where am I allowed to put `x-mcp-header`?**

Only on properties that are statically reachable from the schema root, meaning every step of the path is a `properties` key. Under Model Context Protocol (MCP) revision 2026-07-28, `x-mcp-header` (which mirrors a parameter into an `Mcp-Param-{name}` HTTP header) works on nested object properties if that holds.

The path must not pass through:

* `items` or any other array keyword
* `oneOf`, `anyOf`, `allOf` or `not`
* `if`, `then` or `else`
* `$ref`

An annotation placed anywhere else is invalid and makes the whole tool definition invalid. Streamable HTTP clients must then exclude that tool from the `tools/list` result.